**Q: Feels odd, but can I talk to the advisor model myself from my prompt? I want shorter plans from it.**

You can, and it works better than describing the advisor. In the Claude API's advisor tool (beta), a stronger advisor model guides the executor model that runs your task. The advisor receives your system prompt and user messages as quoted context, and it follows instructions addressed to it much more reliably than third-person statements about how it should behave.

Of the placements Anthropic tested, a line in the user message was the most effective:

```text
(Advisor: please keep your guidance under 80 words. I need a focused starting point, not a comprehensive plan.)
```

The advisor can still exceed the limit, because this is a soft request.